The quietest deal in a Salesforce pipeline is the one with no logged activity at all, and that deal shows a null where a date would be. For this reason Anthropic's `crm-autopilot` skill, in the small-business plugin, does not read the null as "no data" when it looks for stale deals; it counts such an opportunity as the quietest. The field concerned, which completed Tasks and Events set, is `LastActivityDate`.